A two-sheet Excel workbook is the deliverable for a discounted cash flow (DCF) valuation built under one of Anthropic's financial-services skills. One sheet calculates the cost of capital and is named WACC (weighted average cost of capital). The other, named DCF, contains the whole model: Bear/Base/Bull cases, with three sensitivity tables beneath them. Inputs all carry cell comments, cells are color-coded, borders are professional, and a 1/2/3 case selector works with an INDEX/OFFSET consolidation column. The file name follows the pattern `[Ticker]_DCF_Model_[Date].xlsx`. These instructions to Claude come from the `dcf-model` skill in the model-builder agent plugin of the anthropics/financial-services repository.